**Returning to a paid Claude plan after canceling**

A person who once paid for Claude, canceled, and later comes back hoping to use a promotion is still counted as a past paid subscriber. That history is enough to make the person ineligible, since promotions and coupons generally go only to those trying a paid plan for the first time. No current subscription is needed to trigger the result, which Claude reports with the error message "This promotion is not available for your account".